Nadia inherited a payroll script and has been patching it. She has three worries about her changes: comments that no longer match the code, tests that miss real behavior, and errors that vanish without a trace.

Three of the six agents in the PR Review Toolkit plugin match those worries. The comment-analyzer agent verifies comment accuracy against the code, identifies comment rot (such as misleading or outdated comments) and checks documentation completeness. The pr-test-analyzer agent reviews behavioral test coverage, identifies critical gaps and evaluates test quality. The silent-failure-hunter agent finds silent failures, reviews catch blocks and checks error logging.

The plugin's `review-pr` command has review aspects named `comments`, `tests` and `errors` for these areas. Nadia can pass them as arguments, for example:

```
/pr-review-toolkit:review-pr tests errors
```